**Porting `"thinking": {"type": "between_tools"}` to `claude-opus-5-6`**

This setting turns off up-front thinking on Claude Sonnet 5.5 and causes a 400 error on Claude Opus 5.6. Converting the Messages API request takes three edits. First, delete `thinking` or change its type to `"adaptive"`. Second, where less thinking is wanted, lower the effort level, which controls how much the model thinks. Third, increase `max_tokens` so that thinking has space; here it goes from 4096 to 16000.

```json
{
  "model": "claude-opus-5-6",
  "max_tokens": 16000,
  "output_config": { "effort": "low" },
  "messages": [{ "role": "user", "content": "..." }]
}
```